**Q: I have a Clear Street account. I assumed the Clear Street plugin for Claude only pulls public market prices and can't see my own holdings. Is that right?**

No, it reaches your own account as well. According to its Claude marketplace listing, Clear Street MCP gives you access to your Clear Street account information, and the listing names balances, positions, orders, trades and portfolio history as examples. Real-time market data and finance news come in addition to that account information. So the listing describes two kinds of data from the one plugin: what is in your Clear Street account, including your positions, and what is happening in the market.